**Tracking a managed MCP server's tenant or the claude.ai import client in Claude Desktop**

When an update to the Claude Desktop deployment configuration adds, changes or removes a managed MCP server's preset, search provider, tenant, client, cloud or scope, the Compliance API records the path, for example `mcp.managedServers["<server name>"].tenantId`. A change to the claude.ai import client id is recorded as `claudeAiImport.oauthClientId`. Although neither is an inference setting, both are listed, without their values, in the `identity_settings_changed` array of the `claude_desktop_deployment_configuration_updated` activity that `GET /v1/compliance/activities` returns.